An agent that resends its full history, earlier reasoning included, needs a dependable place to learn whether the Claude Messages API removed or flagged any of those thinking blocks. The response body has one. Send the beta header `thinking-binding-controls-2026-08-01`, and each reply from a thinking-capable model gains a top-level array that is a sibling of `usage`. Its name is `input_transformations`, and it is the reporting surface that counts as the contract, so build your checks on it.